**Same `Role` case: fatal in one spot, harmless in another?**

*PHP. One usage crashes, the other only annoys the linter. I don't see the logic.*

The outcome depends on where the enum case goes. In the Claude PHP SDK for API version `2026-10-21`, `withRole()` accepts only the string, so handing it a `Role` case throws a `TypeError` at runtime. A `Role` case used as `'role'` in a message array still works, though PHPStan now reports it. Write the string there, such as `'user'`. If you were calling `withRole()` to turn a message into a different role, build that role's class instead, for example `AssistantMessageParam` or `UserMessageParam`.